**How do I know when a hook has finished in the TypeScript Agent SDK, and whether it worked?**

Watch the message stream for `SDKHookResponseMessage`, which arrives when a hook finishes executing. It has `type: "system"` and `subtype: "hook_response"`. Its `outcome` field is `"success"`, `"error"` or `"cancelled"`. The message identifies the hook with `hook_id`, `hook_name` and `hook_event`, gives you `output`, `stdout` and `stderr`, and includes `uuid` and `session_id`. The `exit_code` field is optional, so your code should allow for its absence.

```typescript
import { query } from "@anthropic-ai/claude-agent-sdk";

for await (const message of query({ prompt: "Hello" })) {
  if (message.type === "system" && message.subtype === "hook_response") {
    console.log(message.hook_name, message.hook_event, message.outcome);
  }
}
```